**Q: My MCP Inspector `secrets.json` has 0600 permissions and no key. Who can still read it?**

Mode `0600` keeps out other non-root users on the machine, and only while that mode stays in place. Because MCP Inspector v2 writes the file as plaintext when no key is supplied, it remains exposed to:

- root, and on a container host every member of the `docker` group
- anyone holding a copy, whether from a backup, a snapshot, a synced home directory or a commit
- any program running under your user account

The last item includes the stdio MCP servers that the Inspector itself launches, since those run as you.